**Do browser and computer actions also run eagerly?**

*Using toolsets with the Anthropic Python SDK tool runner, `stream=True` and `run_tools_eagerly=True`. I'm worried that eager mode skips my confirmation step or scrambles a sequence of actions.*

A toolset call, such as a browser or computer action, does run while the reply streams, like other tools in `client.beta.messages.tool_runner()` under these options. Confirmation isn't skipped: the toolset's `confirm` is still asked before the call runs.

Two rules cover the calls that follow within the same toolset and reply. Once one of a toolset's calls is held, which is what `runner.defer_tool_call()` does, that toolset's later calls in the reply wait with it until your loop body ends. Once one of its calls fails, those later calls are not run at all.